**How do I restore the original key on my GCS bucket, and can I disable the other one?**

*Someone changed the default key on our Google Cloud Storage bucket for Enterprise Frontier Safeguards customer-owned storage, and attach now fails the `encryption` check. I want to revert and clean up the stray key.*

Revert by applying your setup again, from the folder you used originally and with identical values. Confirm that the plan destroys nothing. Once the key is back, resend the Admin API attach request.

Don't disable the other key. Any objects written while it was the default remain encrypted with it, so it has to stay enabled. If reverting turns out to be impossible, contact your Anthropic account team. Enterprise Frontier Safeguards is a beta feature of Claude Platform.